A library-cataloguing service keeps a spreadsheet that maps each client library to its Claude usage. Now that several libraries want to pay Anthropic for that usage themselves, the developer wonders how Claude Platform will know which library a request belongs to.

Linked billing, a beta feature of Claude Platform OAuth, uses two objects. The first is a user profile: a record in the developer's own Claude organization that stands for one customer. The developer creates one for each library. The second is a connection, which appears when a library links its Claude organization to the developer's OAuth app. It ties that library's organization to its user profile.

On later Claude API requests, the back end names the user profile in the `anthropic-user-profile-id` header, and the body's `billing_policy` field decides whether the library or the developer pays.